**Q: Can any Claude customer have Anthropic bill them for the Claude usage inside Cosmos by Harness?**

Not any customer, because there is a condition. Cosmos by Harness supports linked billing, a feature that is in beta. You can link your Claude Platform organization in Cosmos by Harness if Anthropic bills that organization directly. After the organization is linked, Anthropic bills you for the Claude usage in Cosmos by Harness. The thing to confirm first is therefore whether your Claude Platform organization is billed directly by Anthropic, since linking depends on it.